The append-only fix is the code change that stops a harness from editing earlier parts of a Claude API conversation, so that preserved thinking stays valid. That fix can itself be a change in conversations already running. Ship it the way any release touching `system` or `tools` is shipped: new conversations take the new versions, and running ones keep what their last successful request sent. Safety changes and required deletions of secrets, injected text or personal data are the exceptions, and they reach running conversations too.